# Starting a Managed Agents session with or without `initial_events`

A Claude Managed Agents session can receive its first input at creation or through a later `sessions.events.send` request. The choice changes the number of requests and the shape of the OpenTelemetry trace.

**With `initial_events`.** One request creates the session and begins its first turn, so the session comes back running. This suits a handler that already holds the user's message. In the Python SDK, with `BETAS` as your `betas` value:

```python
session = client.beta.sessions.create(
    agent=agent.id,
    environment_id=environment.id,
    title="OTel cookbook demo",
    initial_events=[
        {"type": "user.message",
         "content": [{"type": "text", "text": "Which acme-billing version is newest?"}]}
    ],
    betas=BETAS,
)
```

**Without `initial_events`.** The first `sessions.events.send` starts the first turn.

| Choice | Request that starts turn one | Parent of the first `anthropic.session.turn` span |
|---|---|---|
| Pass `initial_events` | `sessions.create` | `anthropic.sessions.create` |
| Omit it | first `sessions.events.send` | the span of that `sessions.events.send` request |

Both rows follow one rule: the Claude API parents each turn under the request that started it. The rule also covers later turns. When the agent waits on a custom tool, the `sessions.events.send` request delivering the `user.custom_tool_result` starts the next turn. A client loop that reopens the event stream at that point shows two `anthropic.sessions.events.stream` spans for a session with one custom tool round trip.

Turn spans are API spans, available on the Claude API only and delivered to a destination registered in the Console. This tracing is in beta, so queries built on these span names may need updating between versions.